**Q: What kinds of fields can an MCP elicitation form hold? I'm hoping to let people type in a free-form list of tags.**

A free-form array isn't among the options. In MCP specification 2026-07-28, a server collecting input with a form-mode `elicitation/create` request describes the form in `requestedSchema`, and each property there must be a `PrimitiveSchemaDefinition`. That type is a union of four schemas: `StringSchema`, `NumberSchema`, `BooleanSchema` and `EnumSchema`.

Nested objects are excluded. Arrays are permitted in one case only, the multi-select enum, where the user picks several values from options you define. If your tags come from a known set, a multi-select enum covers it.